**Can an agent that summarizes scraped web pages keep shell access with no approval step? It's only summarizing.**

That combination is the one to avoid in Claude Managed Agents (beta). Scraped pages are untrusted input, meaning text that you didn't write and can't vouch for. When an agent reads such input, none of its tools that write files, run commands, or change records should have `permission_policy` set to `always_allow`. The `permission_policy` is the per-tool setting for approving risky actions, and a shell tool runs commands, so it falls under the rule.

The review covers more than that one tool. Look at everything the agent holds while it reads the pages, both its tools and its credentials, and decide whether a summarizer needs each of them.